Accountants who want ready-made help in Claude Cowork with close week can start from a set of eight skills: /journal-entry plus seven others. These skills come built to read source documents and turn them into a structured accounting record. They arrive together in the Finance plugin, which covers journal entries, reconciliation, financial statements and variance analysis, and aims to make audit prep and month-end close go faster.